Up to 128 dynamic workflow agents can be working at the same moment on one self-hosted Claude Managed Agents server. A workflow agent is one of the agents started by an agent-written script, which the server executes in the background as a workflow run (a beta feature). By default a single run can start 1,000 agents, which is a separate count from how many one server runs at once. The 128 figure holds while the server keeps the default value of `scheduler.max_concurrent_turns`.